People who want to be walked through launching their first Cowork workflow, one step at a time, can attend a session that Anthropic's Customer Success Team holds on multiple dates. Amelia Pedone and Shannon McNeil of that team are listed as the featured speakers. The recurring webinar is titled "Building your first workflow with Cowork."